Government agencies gained public beta access to two Anthropic products, Claude Code and Claude Cowork, on July 7, 2026. Anthropic did not build a different application for them: agencies got one built on the same application its commercial customers use, delivered through an environment authorized at the High level of FedRAMP, the US federal cloud authorization program. The offering that carries both products to agencies is called Claude for Government Desktop.